**Q: How much deliberation does skill-creator want from Claude when rewriting a skill after review?**

A lot. Anthropic's skill-creator skill (claude-plugins-official repository) tells Claude that the task is important and that "your thinking time is not the blocker," so it should take its time and mull things over.

The skill suggests a two-pass method: write a draft revision, then look at it anew and make improvements. It also asks Claude to do its best to get into the user's head and understand what they want and need. This advice follows the skill's four principles for improving a skill from user feedback.